The Gmail connector in Claude is set up from the Connectors page, where a user connects Gmail. After connecting, the user asks Claude about an attachment, such as a PDF or Office file in one of their emails, and Claude can download it and read or work with it. In chat, code execution and file creation need to be on for this to work.